**Q: I think I added a customer's key under the wrong user profile, and attaching it now fails with `key_profile_mismatch`. Which field do I check in the Go SDK, and can I delete the key?**

Look at `UserProfileID` on the external key. That's the name in Go and C#; the field is `user_profile_id` in the API, `userProfileId` in Java and `userProfileID` in PHP.

The `key_profile_mismatch` error can appear when a platform that offers Enterprise Frontier Safeguards (EFS) on Claude Platform attaches a customer's key. Deleting the external key and adding the customer's key again is an option when two conditions both hold:

- The key's user profile ID is wrong or missing.
- No workspace uses the key.

Confirm the second condition before you delete anything, because this fix applies only to a key that no workspace uses.